The `data` array in the example 200 response of the Claude API's List RBAC Group Members endpoint holds a member with five fields: `created_at` (a timestamp), `email`, `rbac_group_id`, `type` and `user_id`. The `type` value is "rbac_group_member".

```json
{
  "created_at": "2024-10-30T23:58:27.427722Z",
  "email": "user@example.com",
  "rbac_group_id": "rbac_group_012rppKaSVsmTo6NqRDXQXNF",
  "type": "rbac_group_member",
  "user_id": "user_01WxYzAbCdEfGhJkMnPqRsTu"
}
```

Use of the endpoint is limited to Claude Enterprise organizations.